When a customer's team needs to read what was sent in a prompt and what came back in the response, the encrypted Sealed Safety Data category of Enterprise Frontier Safeguards (EFS, in beta) won't serve, because the team can't read it. EFS has a separate category that holds a readable copy of the prompt and response for the team. That copy is called a Transcript.